A third of traffic is the suggested threshold: instructions relevant to that share or more belong in the system prompt, and everything else belongs in skills. The share can be anticipated before launch or observed in production. Frequency matters because each skill load costs a model turn, though the right split also depends on how traffic is distributed and what agent behavior evals reveal. Anthropic offers this as a starting point in its September 2, 2026 guide to commerce agents.